Check for prior work first, then save notes while working: that is the order set out for Claude when it has file-based memory on the Claude API. The check is a `view` call that looks for earlier progress, and the notes cover status, progress and thoughts. A warning gives the reason. The context window might be reset without notice, and anything missing from the memory directory is at risk of being lost. The warning is labeled "ASSUME INTERRUPTION", and the whole instruction is the memory protocol, which the API adds automatically once the memory tool (`memory_20250818`) is listed in `tools`.